**Q: Ran a script against the Claude Tag API yesterday and I'm not sure which settings it ended up modifying. Do I have to diff everything by hand?**

Start with the Claude Tag Activity Feed events, which show which settings a change touched. They are the place to check what changed when you debug the Claude Tag API, a beta that's available to Claude Enterprise organizations only.

Pair them with a second check if you also want the present state. Reading what applies in a channel shows each setting and where it comes from. Use the Activity Feed events to learn which settings your script's changes touched, then read an affected channel to see what applies there now.